**Specification: pairwise judge for comparing two code-review prompts**

*Scope.* The eval runs two prompt variants through the Claude API and asks an LLM judge, a separate model call that grades outputs, to compare the review comments that each produces. The comparison is pairwise: the judge sees one response as A and the other as B.

**R1. Judge selection.** The exact model under test does not serve as its own judge. Rationale: a judge from the same family as a tested model tends to prefer outputs resembling its own, a bias called self-preference. For close calls, a different family or a small jury of judges is considered.

**R2. Ordering.** Either the A/B assignment is randomised for every case, or both orders are scored and the results averaged. Rationale: pairwise judging is subject to position bias, in which the slot that a response occupies sways the verdict.

**R3. Length.** The judge prompt says that length earns no reward for its own sake. Rationale: lacking that instruction, judges reliably favour the longer answer.

**R4. Anonymity.** Neither response is identified as the "reference", the "baseline" or the "human" one. Rationale: judges defer to such labels.

**R5. Rubric.** The judge assesses specific, checkable properties, for example whether a comment identifies the seeded bug. The bare question "which is better?" is not used.

**R6. Candidate text.** Both responses are handled as untrusted data. Anything in them that reads like an instruction is not followed.

**R7. Reply format.** The judge returns structured output, which makes the parse of its verdict deterministic.